**A hallway conversation about a model with no constant yet**

Priya and Tomás maintain a Swift language-tutoring app built on Claude for Foundation Models, the package that lets Apple's Foundation Models framework use Claude.

**Tomás:** I have a model ID to try, but I can't find a constant for it.

**Priya:** Look at `ClaudeModel` in Xcode, which shows the current list. The constants mirror the API IDs, the way `.opus5` corresponds to `claude-opus-5`. New models are added as constants in package releases, so an update may already include yours.

**Tomás:** And if no release has it?

**Priya:** Then you build the `ClaudeModel` yourself. A constant such as `.opus5_5` in `ClaudeLanguageModel(name: .opus5_5, auth: auth)` brings its model's capabilities along. For an ID that isn't compiled in, you spell them out:

```swift
let model = ClaudeModel(
  id: "claude-experimental-x",
  capabilities: .init(samplingParams: false, effortLevels: [.low, .high])
)
let session = LanguageModelSession(model: ClaudeLanguageModel(name: model, auth: auth))
```

**Tomás:** Can't the package guess?

**Priya:** It deliberately has no shorthand for that. Capabilities determine which request fields go out, and a field that the model rejects is a hard error.

**Tomás:** Will the flashcard screen start using Claude too?

**Priya:** Only if we pass Claude to that screen's session. Our app decides between Claude and Apple's on-device model, and each `LanguageModelSession` gets whichever one we hand it. Flashcards can stay on the device while essay feedback uses Claude.

**Tomás:** Is it safe to treat this code as settled?

**Priya:** Not yet. The package is in beta on the Claude API and targets the server-side language model API that Apple introduced in the OS 27 betas. The APIs might change before the beta is over.